**Can I change just the title of a Zoom meeting without resending everything else? I think PATCH allows that.**

It does, according to the rest-api skill of the Zoom plugin, a partner-built Claude plugin in anthropics/knowledge-work-plugins: "You only need to include fields you want to change." The title is the `topic` field. The plugin shows partial updates through its `updateMeeting` helper, which sends its third argument as the JSON body of `PATCH https://api.zoom.us/v2/meetings/{meetingId}`. One call changes only the topic, and another changes only settings:

```javascript
// Only update topic
await updateMeeting(accessToken, meetingId, {
  topic: 'New Topic'
});

// Only update settings
await updateMeeting(accessToken, meetingId, {
  settings: {
    waiting_room: true,
    mute_upon_entry: true
  }
});
```